**Setup checklist before I ask Claude for customer personas?**

You need two things in place. First, upload your customer research files, such as interview transcripts and survey responses. Second, enable Claude's access to the systems that hold customer records: your CRM (customer relationship management tool), like HubSpot, and your customer service data, like Intercom. This combination is the required context for the task, because Claude finds its behavioral patterns by analyzing all of your data sources together. Once the files and both kinds of tools are available, ask Claude for the personas.